**When should I hold back or skip the advisor nudge? Half our tickets are one-line fixes.**

The nudge, a user message reminding the executor model to consult the advisor model, raises the call rate, so trivial tickets can end up with a consult they didn't need. On a mixed workload using Claude's advisor tool (beta, header `advisor-tool-2026-03-01`), you have two options. One is to raise `NUDGE_TURN`, the assistant turn before which the reminder is injected, from its default of 2 to 3, so two-turn tasks finish before it fires. The other is to send it only when a task-complexity signal you already compute marks the task as hard.

Skip it entirely if your system prompt contains restraint language such as "reserve the advisor for genuine uncertainty," because the two instructions conflict.